**We're keen to monitor the Claude Cowork virtual machine, but the security vendor we've used for years isn't on Anthropic's approved list. Are we stuck?**

Not necessarily. Claude Desktop won't install an endpoint detection and response (EDR) sensor package in the local Cowork virtual machine unless an approved vendor's key signed it, but the vendor can apply to join the integration through Anthropic's form for EDR vendors. The application comes from the vendor, so ask yours to submit it. If your organization has an Anthropic account team, also tell them you need that vendor. The integration is in beta for Team and Enterprise plans.